**Q: Confused. My Claude Opus 5.5 request sets `budget_tokens`, and nothing in it says "disabled", yet the error complains about `thinking.type.disabled`. Is that a bug?**

That message covers both cases. Claude Opus 5.6, Claude Sonnet 5.6 and Claude Opus 5.5 return a 400 with `"thinking.type.disabled" is not supported for this model` when a request sends `thinking: {type: "disabled"}` and also when it sends `budget_tokens`. Omit `thinking` and control how deeply the model thinks with `output_config.effort`. The default is `medium`, so set it when you want another level:

```json
{
  "model": "claude-opus-5-5",
  "max_tokens": 2048,
  "output_config": {"effort": "high"},
  "messages": [{"role": "user", "content": "Review this migration plan."}]
}
```